Before signing off on a sprint, the lead developer at a craft brewery chain asks whether her team can pull Claude's Slack configuration into their internal admin portal instead of clicking through screens. Two checks decide it.

The tool for the job is the Claude Tag API, which reports the settings that apply to Claude in each Slack channel and where each value comes from. The first check is the plan: the Claude Tag API is available to Claude Enterprise organizations only, so the project can go ahead only if the brewery is one. The second check is maturity: the API is in beta, and its beta header is `experimental-claude-tag-2026-10-21`. Her project notes should record that exact string and describe the integration as built on a beta API.